# Recipe cards for `client.files.upload()` in the Anthropic TypeScript SDK

Every card below fills the `file` parameter of `client.files.upload()` in `@anthropic-ai/sdk`. The parameter accepts a web `File`, a `Response` from the built-in `fetch`, an `fs.ReadStream`, or whatever `toFile` returns. All cards share this setup:

```typescript
import fs from "node:fs";
import Anthropic, { toFile } from "@anthropic-ai/sdk";

const client = new Anthropic();
```

**Card 1: text built in memory with the web `File` API.** The `type` given to the constructor becomes the content type.

```typescript
await client.files.upload({
  file: new File(["meeting notes"], "notes.txt", { type: "text/plain" })
});
```

**Card 2: content at a URL.** Hand over the `Response` itself. The SDK sends the content type that the response already has.

```typescript
await client.files.upload({ file: await fetch("https://somesite/file") });
```

**Card 3: a file on disk.** A bare read stream is accepted, but it has no type, and typeless uploads travel as `application/octet-stream`. Wrapping the stream in `toFile` attaches a type. The name argument can be `undefined`.

```typescript
await client.files.upload({
  file: await toFile(fs.createReadStream("/path/to/file"), undefined, {
    type: "application/json"
  })
});
```

**Card 4: raw bytes.** A `Buffer` or `Uint8Array` goes through `toFile`, whose three arguments are the data, a file name and an options object holding `type`.

```typescript
await client.files.upload({
  file: await toFile(Buffer.from("meeting notes"), "notes", { type: "text/plain" })
});
await client.files.upload({
  file: await toFile(new Uint8Array([7, 8, 9]), "bytes", { type: "text/plain" })
});
```

`toFile` is a named export, imported in braces beside the default `Anthropic` export, and each call to it is awaited before the upload begins.